Users of third-party (3P) Claude Desktop deployments were once asked to sign in to the gateway again whenever their access token expired. From 2026-08-20 the renewal took place without a prompt, provided the gateway issues a refresh token as well. This was a change to gateway device-code sign-in, delivered in Claude Desktop v1.34493.0.